**Do I have to learn a special query syntax before the LogRocket plugin for Claude Code is any use to me?**

No. The way to use the LogRocket plugin for Claude Code is to ask Claude naturally about your LogRocket data. Its marketplace listing suggests trying prompts such as these:

- "Find sessions where users hit errors on the checkout page in the last 24 hours"
- "What are the top issues affecting users this week?"
- "Show me sessions with rage clicks on the signup form"

Each one is an everyday sentence, and none of them mentions a tool name.